After a merger, a fleet-maintenance report writer must add a sign-in return address on its partner's domain. The engineer wonders which edits trigger ownership checks, since last month's logo update asked for none.

For a live Linked billing app (Claude Platform OAuth, beta; customers pay for the app's Claude usage), the Claude Console asks for domain proof only when the homepage or a redirect URI changes. It then checks every domain of the app, edited or not, and names each one that no proven domain of the organization covers. For each, the engineer adds the DNS TXT record, clicks **Check**, waits for **Proven**, and finally clicks **Save and send**. Redirect URIs may then be on domains other than the homepage's, provided the organization proves each one. The change goes to review, limiting new connections to test users. Invoiced-billing organizations get no domain check.